Dana runs a landscaping company and wants the same handful of numbers every week, but she is tired of explaining which ones each time she asks. Anthropic's Small Business plugin includes a skill for this called report-pack. It delivers an owner's custom recurring report pack on a set cadence. The pack is defined once and is then delivered on schedule without Dana having to ask again.

The skill's instructions are in the GitHub repository anthropics/knowledge-work-plugins, in the file `small-business/skills/report-pack/SKILL.md`. Dana can install the plugin in Cowork from claude.com/plugins, or in Claude Code with these commands:

```bash
claude plugin marketplace add anthropics/knowledge-work-plugins
claude plugin install small-business@knowledge-work-plugins
```

The plugin's README notes that it does not provide financial, tax, legal or HR advice, and that owners should review all outputs before use.